**No MDM, no admin policy here at all. Do I still need `parentSettingsBehavior` for my Agent SDK app's managed settings to apply?**

No. The Claude Code setting `parentSettingsBehavior` only matters when two things are present together: managed settings from an embedding host process, such as the Agent SDK or an IDE extension, and an admin-deployed managed tier. Without an admin-deployed tier the key has no effect, whichever value it holds.

In your situation the host's settings apply as the only managed tier. They are still filtered, though, so being the sole tier doesn't mean that every key your app supplies goes through untouched. The choice between `"first-wins"` and `"merge"` becomes relevant once an administrator deploys managed settings.